# A pairing session on a slow Claude API report writer

*Two engineers look at an app that drafts sales summaries with the Claude API.*

**Mira:** Users say it's slow. Shall I lower effort?

**Tomas:** First tell me where the seconds go. Each workload shape has its own levers, and every lever has cases where it does nothing or needs care. Is anyone waiting on these summaries?

**Mira:** On the dashboard, yes. The weekly archive run has no audience.

**Tomas:** Then the archive run isn't a latency problem. It belongs with the `cost-optimize` workflow and Batch Processing. What does the dashboard user see?

**Mira:** A blank panel, then a long report all at once.

**Tomas:** That's two issues. For the blank panel we can stream, use the thinking display, show a status line, or have no thinking up front. A voice product would use a spoken holding phrase. Those mostly change how the wait feels, less so its length, and a display setting can even postpone the first text.

**Mira:** And the long report?

**Tomas:** Ask for a specific output shape or use structured outputs, and drop commentary between tool calls. A tight shape can remove content the summary needs, though. Because this runs as an agent, briefer replies also change its later steps.

**Mira:** Suppose the logs show that thinking makes up most of the output.

**Tomas:** That's when lowering effort fits, and we can set it per message if some turns are harder than others. Switching thinking off altogether is the steepest trade. Either choice gives up capability directly, so we'd run the eval and look at the typical wait and the slow tail separately.